A translation agency is designing an MCP gateway that routes its agents to a glossary tool and to a partner's typesetting tool. The draft passes each incoming `Authorization` header along, so that the downstream tools see who called.

With self-hosted Claude Managed Agents, that header can hold an agent token, a JWT that the server signs to name the agent. Holding it is enough to act as that agent at its audience until it expires, so forwarding it would hand the partner that ability. The gateway should never pass the token on, and it should call each tool with a credential of its own.

The same reasoning applies to direct connections: tokens should go only to MCP servers whose operator the agency trusts. In the server's `agent_identity` settings, each audience lists `urls`, the URL prefixes that limit where the server sends a token.